A finance operations manager is letting an agent prepare large supplier payments. One wrong transfer would be costly, and he asks whether the agent should ever send one without somebody looking first.

Anthropic's guide "Zero Trust for AI agents" answers with human-in-the-loop approval for high-risk actions, its Advanced tier capability for output filtering. The implementation has three requirements:

- Require human review before executing actions with significant consequences.
- Present clear descriptions of intended actions.
- Log approval decisions for audit.

For the payments, a person would read a clear description of the intended transfer and approve it before it runs, and that decision would be recorded.

His team need not have reached the Advanced tier elsewhere to adopt this. The guide says human-in-the-loop review is "valuable at any tier and absolutely necessary for high-risk actions."